drive-automation-session is one of the skills in the Testing plugin, the Claude marketplace plugin for the Kobiton mobile testing platform. It drives a Kobiton device from an intent stated in natural language, and the device is one that has already been reserved. To do so, the skill opens an automation Appium session directly against the Kobiton WebDriver hub and then runs an observe-decide-act loop.